**Q: We upgraded Claude Code and our OpenTelemetry logs now contain the model's replies. We only ever enabled prompt logging. What changed?**

Claude Code 2.1.193 (June 25, 2026) added the `claude_code.assistant_response` OpenTelemetry log event, which contains the model's response text. The text is redacted unless `OTEL_LOG_ASSISTANT_RESPONSES=1`, with one catch: when that variable is unset, it follows `OTEL_LOG_USER_PROMPTS`. Deployments that already logged prompt content therefore started receiving response content on upgrade, without changing any configuration.

To keep logging prompts only, set the variable explicitly:

```bash
export OTEL_LOG_ASSISTANT_RESPONSES=0
```

Leaving it unset won't give you prompts-only logs while prompt logging is on. If you do want response text in the event, set `OTEL_LOG_ASSISTANT_RESPONSES=1`.